A department with strong training completion but low access, a training gap that prompted a gamification initiative, and licenses moved to employees who needed them: Anthropic's customer story on Jamf's Claude Enterprise rollout lists these three as decisions that came from a single tool. Jamf, which manages and secures Apple devices, got them from the interactive department scorecard that its AI program team had built using Claude.